Marisol runs a small translation agency and has started relying on an AI tool for first drafts. She wants a structured way to learn what such tools can and cannot do, and she would like something to show her business partner when she has finished.

Claude Academy, at academy.claude.com, offers a course that fits this goal: "AI Capabilities and Limitations". Its title names the subject she is curious about, and it has a fixed length of 13 lessons, so she knows the size of the commitment before she begins. The course ends with a Course Quiz and a completion badge.

To take it, Marisol goes to academy.claude.com, finds "AI Capabilities and Limitations" among the courses, works through the 13 lessons and then reaches the Course Quiz and the completion badge at the end.